A label like FYE Jan 2025, giving the fiscal year end, is how a model marks a company whose fiscal year is not the calendar year. If figures were restated, the model takes the restated numbers and records that in its assumptions. If "Other" lines are material, the notes are checked for their breakdown, and if depreciation and amortization sits inside COGS or SG&A, the cash flow statement supplies it. These fixes come from "Handling Common Filing Variations" in the SEC Filings Data Extraction Reference of the 3-statement-model skill, in Anthropic's anthropics/financial-services repository.